Embedding and contextualization are the second and third stages of Claude's text processing on Google Cloud's Vertex AI. Embedding converts each token, a small chunk of the input text, into a long list of numbers that represents all possible meanings of that word, much like a number-based definition. Contextualization then adjusts each embedding based on its neighbors, which highlights the meaning that makes the most sense in context, such as the intended sense of "quantum".